One request on the Claude Messages API can involve the prices of more than one model. That happens when a safety classifier declines the request and the API runs it again on a fallback model. The requested model's prices don't carry over to the retry, since every attempt follows the pricing of whichever model performed it. A developer estimating costs for the `fallbacks` field should therefore check the fallback models' prices too. This is how server-side fallback, a beta feature, is billed.